**I asked Claude in Slack to "fix the failing import" and it went off editing a totally different repo than I meant. Why would it do that, and how do I get it back on track?**

Your request didn't name a repository, so Claude Tag picked one from the channel's grants, the repositories that the channel is allowed to use. That pick can be the wrong one.

To fix it, start a new thread and name the right repository in your first message, for example:

> in `acme/data-pipeline`, fix the failing import.

Naming the repository up front is also how you prevent the problem, since Claude then doesn't have to choose from the channel's grants.